Kenji's nightly Claude workflow ran fine until an automation account edited its timing. Now it fails every night before Claude begins. He is puzzled, because a timer starts the job and no one clicks anything.

The Claude Code GitHub Action applies a human actor check on every event. It rejects a bot actor unless that bot is listed in the `allowed_bots` input, which keeps bots from triggering Claude in a loop. A rejected actor makes the run fail.

Scheduled runs are not exempt. GitHub attributes them to a repository user, usually the one who last changed the workflow's `cron` schedule. In Kenji's repository that user is now a bot, so the check rejects the run. He fixes it by listing that bot in `allowed_bots` on the Action's step. A `schedule` trigger does skip the separate write access check, which is why only the bot check matters here.